**Q: `anthropic_beta_claude_tag_slack_channel`: inputs and outputs?**

This data source in the Anthropic Terraform provider (public beta) reads a Slack channel set up for Claude Tag. It has four arguments, all optional:

- `betas`: extra values for the `anthropic-beta` header.
- `find_one_by`: a lookup that uses Slack's identifiers.
- `id`: the channel's identifier, starting with `slch_`.
- `include_inherited`: whether `settings` takes the settings levels above the channel into account.

Five attributes are read-only. `created_at` is the time the channel was set up, and `updated_at` is the time Claude Tag's record of it last changed. `settings` holds the stored or applied settings, `slack` holds Slack's own identifiers for the channel, and `sources` gives the settings level that each value comes from.